**After a refusal fallback, my plan is to delete the `fallback` block and pass the rest of the reply to `add_message()`. Is that the right cleanup in Rust?**

That is backwards. In the Claude API Rust SDK (in beta), a response produced with server-side refusal fallbacks (beta `server-side-fallback-2026-07-01`) needs the opposite edit. The `fallback` block, which you identify with `block.kind() == "fallback"`, must stay in `message.content`. What has to go is the thinking and the tool calls positioned before it, because the model that refused wrote them.

Order matters too. Strip those blocks first, and only then call `tool_uses()` to collect the tool calls or `params.add_message(message)` to carry the reply into the next turn of the conversation.